A developer at a real-estate listings site runs his stack on Google Cloud and wants Claude to draft property descriptions from agents' notes. While planning, he finds two similarly named ways to get Claude there. He worries that only one of them will accept ordinary prompt-and-reply calls.

Both accept them. The Messages API, the direct prompting interface for Claude, is available on Claude Models on Google Cloud (Anthropic managed) and on Claude Models on Google Cloud (Google managed). In each variant the status is "Available" for all models, and support is stable.

So the description generator can be built on the Messages API whichever variant his team settles on. Messages API availability is the same for the Anthropic managed and Google managed options, which leaves his team to choose between them on other grounds.